A YouTube thumbnail or cover with a correctly spelled headline is the first output named in one Claude marketplace listing. The user brings an existing image, and the plugin finishes it with the headline in place. That listing belongs to ZSky, a plugin for completing images in Claude, and correct spelling of the headline is part of what the listing promises.